GitLab places security and speed at the core of its value proposition as a DevSecOps platform for software development, deployment and security. When the company set out to embed AI capabilities across that platform, it needed to balance the potential of AI with a privacy-first approach. Anthropic's customer story on GitLab, which describes the company's use of Claude, presents this as a matter of balancing innovation with stability.